**Q: I'm new to MCP. When my server can't finish a request yet, what does it send back, and which fields are mandatory?**

For ephemeral tools, meaning those that accumulate no state on the server, MCP proposal SEP-2322 (Multi Round-Trip Requests, created 2026-02-03) says a server MAY answer any client-initiated request with an `InputRequiredResult`, an incomplete response whose `resultType` is `"input_required"`. Both of its notable fields are optional. It MAY include `inputRequests`, which lists what the server needs from the client, such as an `elicitation/create` request. It MAY also include `requestState`, an opaque string that the client returns on retry. A result can carry both, or only one, as when shedding load with state alone. The SEP has Final status, and the current MCP specification governs any later changes.